`data/tunnel-token` is the file that supplies `TUNNEL_TOKEN` when a Docker Compose deployment of Claude Platform MCP tunnels (research preview) uses programmatic access, the flow in which the setup component authenticates through Workload Identity Federation. Read it with `sudo`:

```bash
export TUNNEL_TOKEN=$(sudo cat data/tunnel-token)
```

The manual flow, which skips programmatic access, gets the value elsewhere. There, `TUNNEL_TOKEN` is the token that you copied from the Claude Console.